Yesterday an economist's setup worked: Claude Science ran her regressions in Ubuntu on her Windows PC, under Windows Subsystem for Linux (WSL 2), connected over SSH from the Claude desktop app. Windows restarted overnight, and this morning Claude can't connect.

An SSH connection to WSL needs the Ubuntu window open or minimized while Claude works, so after a restart she opens Ubuntu again. If Claude still can't connect over SSH, she checks the address by running this in the Ubuntu terminal:

```bash
hostname -I
```

She compares the result with the SSH host she entered in the desktop app, which has the form `username@address` with her Ubuntu username. While Claude works, her computer also has to stay awake with the desktop app open. Shell commands over this connection run with no sandbox and can change her Windows files too.